**Q: Our desk meets first thing every day and I'm always scrambling to write up what happened overnight. Is there something in Claude's Earnings Reviewer plugin for that?**

The morning-note skill is aimed at that job. It drafts concise morning meeting notes that summarize overnight developments, trade ideas and key events for coverage stocks, meaning the stocks you follow. The Earnings Reviewer listing in the Claude marketplace says the skill is designed for the 7am morning meeting format and describes that format in three words: "tight, opinionated, actionable." It is one of six skills in the plugin, alongside audit-xls, earnings-analysis, earnings-preview, model-update and xlsx-author.